You have rewritten both OAuth metadata documents for a server behind a Claude Enterprise MCP tunnel and want Claude to pick up the new URLs. Look at the server's connector. If one exists and takes its URLs from metadata rather than from the **Tunnel OAuth configuration** setting, let 5 minutes pass, and the following sign-in makes Claude fetch the metadata afresh. If none exists, an Owner creates it and leaves **Tunnel OAuth configuration** turned off. This completes the method called split metadata.